**Q: Quick way to see what a background Claude Code session is asking and answer it, without opening the whole chat?**

Use the peek panel in agent view, the research preview screen opened with `claude agents`. Move to the session's row with the arrow keys and press `Space`.

The panel shows the session's most recent output, or the question it's waiting on. It doesn't display the full transcript. To respond, type your reply in the panel and press `Enter`, and the message goes to that session while you stay in agent view. When the latest output isn't enough context, press `Enter` or `→` on the row to attach and read the full conversation. Shortcuts may change while the feature is in preview.